**No Kubernetes here. I'd like a fresh container for every Claude Managed Agents session without writing my own queue-polling code. Options?**

A spawn script fits this case, and it can launch a sandbox on any platform. In this setup for self-hosted Managed Agents (beta), the `ant` CLI runs as a poller on your host:

```bash
ant beta:worker poll --on-work ./spawn.sh
```

The poller claims work, then calls the script given to `--on-work` once for each work item. Here that script is `spawn.sh`, which you write. Its job is to launch a sandbox for that one session, for example with `docker run --rm` and an image whose entrypoint is `ant beta:worker run`.